**Reading Claude stream events in Rust**

*Got a stream back from `create_stream` in the Claude API Rust SDK. How do I iterate it?*

Loop on `try_next()` with `while let`:

```rust
let mut stream = client.messages().create_stream(params).accumulate().await?;
while let Some(event) = stream.try_next().await? {
    if let Some(text) = event.text_delta() {
        print!("{text}");
    }
}
```

Each pass awaits the next event, meaning one item of the streamed response. The `?` propagates an error out of your function, and the `Some(event)` pattern keeps the loop running while events keep arriving. Once there is no further event, the pattern stops matching and execution continues below the loop. Inside the body you decide what to do with each event; this example pulls out any new text with `text_delta()` and prints it.